A brewery's inventory assistant shows staff a short label beside each action. Some tools are set to run without asking and others to wait every time, and the developer has been hard-coding the labels by tool name.

Claude Managed Agents puts the resolved permission policy on the tool-use event, in an `evaluation` object beside the top-level `evaluated_permission` outcome. The two fixed policies appear as these pairs:

| `evaluation` | `evaluated_permission` | Meaning |
|---|---|---|
| `{"type": "always_allow"}` | `"allow"` | The resolved policy is `always_allow`, and the call ran. |
| `{"type": "always_ask"}` | `"ask"` | The resolved policy is `always_ask`, and the call paused for your approval. |

The labels can come straight from those values, and the second pair needs a `user.tool_confirmation` reply. Custom tools differ in one respect: on `agent.custom_tool_use`, `"allow"` means that the call is the application's to run, not that it ran.